To find which OpenShell sandbox serves a given Claude Managed Agents session in the anthropics/claude-quickstarts OpenShell demo, filter the sandbox list by the session's `sesn_...` ID:

```sh
openshell sandbox list --selector "session=$session" --names
```

That ID is produced when the session is created. Creating it takes an agent ID and an environment ID, both extracted from `claude-lock.json` with `jq`, plus an opening user message. The command is `ant beta:sessions create`:

```sh
ant beta:sessions create --agent "$agent" --environment-id "$environment" \
  --initial-event '{type: user.message, content: [{type: text, text: "..."}]}' \
  --transform id --raw-output
```